**Q: I keep hearing "validate your idea," but I don't know what I'm supposed to find out or in what order. Does Anthropic's Founder's Playbook spell that out?**

It does. Anthropic's Founder's Playbook for AI-native startups frames its opening phase, the Idea stage, as four questions to answer in roughly this order:

1. Is the problem real, specific, and frequent enough to build around?
2. Who exactly has it, and is that a market?
3. Is anyone else solving it, and if so, how and how well?
4. What would a solution need to do to solve the problem, and does your idea do that?

The four answers add up to one ultimate question, which the guide words as "Is this worth building?"